**Older sessions appearing in the sidebar**

If sessions from a previous third-party configuration appear in the Claude Desktop sidebar a short while after startup, the background job that put them there is the automatic import of earlier third-party sessions, part of Claude Desktop on 3P. Each computer gets this copy only once. Nothing is taken from the old location, so your originals stay in place, and sessions you had brought in yourself under the new configuration are passed over instead of copied a second time.